# Pre-send checklist for requests in a conversation with Claude API async tools

Applications that trim history or rebuild `tools` for each request need extra checks once a custom tool call has gone async. A call is async when its first `tool_result` was a running result (`"status": "running"`); the results sent afterwards with the same `tool_use_id` are late results. The feature requires a model that supports async tools.

**The `messages` array**

- [ ] For every call still running, the call and all of its results are present. Trimming must skip them.
- [ ] For every call that has ended, the call and its first result are present if any later result of that call remains in `messages`.
- [ ] No empty response is stored. When Claude ends its turn while a call runs, the response's `content` can have no blocks. The API tolerates that response followed by the late result, yet Claude might call `wait` and leave the result unreported, so it is filtered out.

**The `tools` array**

- [ ] The definition of each tool that was called async is still there, even if its calls finished long ago. A request without it returns a 400 error. To keep Claude from using the tool again, use mid-conversation tool changes instead of deleting the definition.
- [ ] The wait tool's entry is included, because `messages` contain a running or late result:

```json
{ "type": "wait_20261101", "name": "wait", "max_wait_seconds": 600 }
```

**Result content**

- [ ] Running and late results obey the usual `content` rules for `tool_result` blocks.
- [ ] None of them contains a `tool_reference` block, which is the one rule that differs. A call that returns such blocks is answered once the tool has finished, with one final result as its first result.